# Version comparison: background service startup in Claude Code

The background service is the Claude Code process that hosts background sessions. Three versions changed how it starts, so the right response to a startup error depends on the version installed.

| Version range | Behavior |
| :- | :- |
| Before v2.1.212 | On Windows, only Windows PowerShell 5.1 was used to start the service. |
| Before v2.1.246 | When an npm reinstall made the binary unrunnable, Claude Code failed at once, without waiting. |
| Before v2.1.257 | The wait for an npm reinstall stopped at ten seconds in every case. |
| v2.1.257 and later | On npm installations, the wait is up to ten seconds, or up to two minutes while an npm install of Claude Code is visibly still running. |

**Windows before v2.1.212.** Where Group Policy blocked PowerShell 5.1, starts failed with `Couldn't start the session — EUNKNOWN: unknown error, uv_spawn`, and having PowerShell 7 installed didn't help. Upgrade to v2.1.212 or later. On an earlier version, run `claude daemon run` in a separate terminal first, then start the session again; the service runs in that terminal's foreground and ends when the terminal closes.

**Windows on v2.1.212 or later.** An `EUNKNOWN` seen while `npm install -g @anthropic-ai/claude-code` is replacing the binary clears on a retry after the install finishes. With no install running, ask the Windows administrator whether a restriction policy blocks the Claude Code executable.

**npm installations before v2.1.257.** The ten-second limit meant `EACCES` appeared while another Claude Code process was still downloading an update.

**npm installations from v2.1.257.** Claude Code retries on its own during the wait. An install that outlasts it produces `Claude Code is being updated by npm on this machine (still not runnable after 2 min, EACCES) — try again when the update finishes`.